Watching his graphics arrive in small groups with gaps between them, a food truck operator asks why they don't all come at once. The social-content-engine skill in Anthropic's small-business plugin paces generation to stay under Canva's rate limit, which its gotchas file gives as 100 requests per minute per token. At Step 6, Claude is to work one calendar row at a time: that row's 3 candidate designs fire in parallel, Claude pauses 30 seconds, and then it moves to the next row. The gotchas file puts this pace at about 12 designs per minute, well under the quota. Its contrasting bad example fires 4 candidates × 8 rows in parallel, reaches about 160 API calls in 90 seconds and leaves the owner blocked.